**Conversation history and projects when seats change**

Users who hold a Standard or Premium seat on Claude Enterprise keep their conversation history and projects when those seat types are retired. Their memories and uploaded files are retained as well. Access to Claude may be interrupted while Anthropic moves the organization to the new consumption model, but the stored data carries through. This preservation of all data is part of the Claude Enterprise seat type migration, which converts seats in place to the single Claude Enterprise seat.